Lukas is a cloud architect at a manufacturer that manages its own encryption keys and sends all Claude Code traffic through a company gateway. He is writing the rollout checklist and wants to know whether that combination calls for any extra configuration.

It does. When an organization uses customer-managed encryption keys and also routes Claude Code through a gateway, those sessions need the `DISABLE_TELEMETRY` variable set. Gateway sessions that use the Anthropic API send operational telemetry to Anthropic by default, and this variable turns it off.

Lukas delivers it to everyone through managed settings, the settings an organization deploys to its developers:

```json
{
  "env": {
    "DISABLE_TELEMETRY": "1"
  }
}
```

He ships it by MDM or a `managed-settings.json` file too, since sessions with a custom `ANTHROPIC_BASE_URL` in a developer's shell or user settings can skip server-managed settings.